**I can run a check but can't add my agent to it**

*Self-hosted Claude Managed Agents, `developer` role. Starting a risk detection check works, yet I can't choose which agents it covers. Bug?*

That's the intended split between roles. Running a check is open to `admin`, `developer` and `user`. These actions need the `admin` role:

- Turning risk detection on or off
- Selecting agents
- Seeing what a check cost
- Dismissing a session
- Turning on automatic pause

A check covers sessions only for the selected agents, so running more checks won't bring yours in. Ask an administrator to select your agent, and then you can run a check yourself.